As of 2026-04-21, a developer could not treat interceptors (components that validate or transform agent context) as an accepted Model Context Protocol (MCP) primitive. An accepted proposal defining them was still a success criterion that the Interceptors Working Group had set for itself, and the proposal behind the group stood at Draft in the charter of that date. That motivating proposal is SEP-1763, "Interceptors".